**Two sales windows in Anthropic's inventory-planner skill**

The inventory-planner skill belongs to Anthropic's small-business plugin, in the GitHub repository anthropics/knowledge-work-plugins. Its starting point is sales velocity, meaning units sold per day, and it instructs Claude to measure this twice for every item:

- 7-day velocity = units sold in the last 7 days ÷ 7
- 28-day velocity = units sold in the last 28 days ÷ 28

Both figures are kept. The skill does not try to choose a winner, because the distance between the short window and the long one carries information. Four patterns are recognized.

When the rates are roughly equal, sales are steady and planning proceeds on the 28-day rate. A much higher 7-day rate signals either an upward trend or one bulk order, so the order detail has to be checked before the number is believed. A much lower 7-day rate suggests cooling demand or a stockout in the middle of the week, which calls for checking whether stock was available all week. A 7-day rate of zero beside a positive 28-day rate means that the item either stopped selling or stocked out, and stock history must be consulted before the item is called dead.

One threshold applies across these patterns. If the two rates disagree by more than 50%, Claude is told to examine the underlying orders before making any recommendation. The skill's illustration is a single wholesale order of 40 units, which makes a slow item look like a bestseller for exactly one week; buying into that spike means overbuying.

The two windows then feed two separate planning numbers. `stockout_velocity` takes whichever rate is higher and drives days of cover and the stockout date. `sizing_velocity` is always the 28-day rate and drives the reorder quantity.